**Create, continue, replay: the message thread request shapes**

Message threads (beta, Claude Messages API, header `message-threads-2026-08-12` on every request) use three request shapes.

Create sends the full `messages`, `system` and `tools`, plus:

```json
"thread": {"type": "create"}
```

Continue sends only the messages since the previous response, omits `system` and `tools`, and adds:

```json
"thread": {"type": "continue", "previous_message_id": "<previous response id>"}
```

Replay has no type of its own. It is a new create request holding the application's full copy of the conversation, sent after the API can't continue the thread.